A crystallographer opens a coordinate file sent by the design team and wonders what it represents: a solved structure, a prediction, or something else. If it came from the `models/` folder of a run following Anthropic's Binder Gauntlet guide, it is a design model.

That folder holds one PDB or mmCIF file for each design. Each file shows the designed complex as it came out of the pipeline, with the binder and the target as separate chains. The guide is explicit that these files are not later predictions and are not experimental structures. To see how well the structure predictors' refolds matched a given model, he can look up the design's `pose_agreement` value in `designs.csv`, which is the DockQ between the design model and each refold, or their mean.